**Acceptance test plan: Claude API access for a new AKS pod (Python SDK)**

The workload under test uses Entra Workload Identity on Azure Kubernetes Service. It obtains a Microsoft Entra token and exchanges it for an Anthropic access token under a federation rule, which matches token claims to a service account.

**Test 1: the exchange succeeds.** Run this inside a pod labeled for Entra Workload Identity. `<APP_ID>` is the client ID of the audience app registration.

```python
import os
from pathlib import Path

import anthropic
import requests
from anthropic import WorkloadIdentityCredentials


def fetch_entra_token_via_federation() -> str:
    federated_token = Path(os.environ["AZURE_FEDERATED_TOKEN_FILE"]).read_text()
    response = requests.post(
        f"https://login.microsoftonline.com/{os.environ['AZURE_TENANT_ID']}/oauth2/v2.0/token",
        data={
            "client_id": os.environ["AZURE_CLIENT_ID"],
            "grant_type": "client_credentials",
            "scope": "api://<APP_ID>/.default",
            "client_assertion_type": "urn:ietf:params:oauth:client-assertion-type:jwt-bearer",
            "client_assertion": federated_token,
        },
        timeout=5,
    )
    response.raise_for_status()
    return response.json()["access_token"]


client = anthropic.Anthropic(
    credentials=WorkloadIdentityCredentials(
        identity_token_provider=fetch_entra_token_via_federation,
        federation_rule_id=os.environ["ANTHROPIC_FEDERATION_RULE_ID"],
        organization_id=os.environ["ANTHROPIC_ORGANIZATION_ID"],
        service_account_id=os.environ["ANTHROPIC_SERVICE_ACCOUNT_ID"],
        workspace_id=os.environ.get("ANTHROPIC_WORKSPACE_ID"),
    ),
)

message = client.messages.create(
    model="claude-opus-5-6",
    max_tokens=1024,
    messages=[{"role": "user", "content": "Hello from Azure"}],
)
print(next(block.text for block in message.content if block.type == "text"))
```

*Pass:* the exchange, which the SDK performs at `POST /v1/oauth/token`, answers `200` with an `access_token` prefixed `sk-ant-oat01-` and an `expires_in` counted in seconds.

*Fail:* it answers `401` `authentication_error` with only `Authentication failed` as the message. Look up why it was denied at `https://platform.claude.com/keys/workload-identity?tab=history`, the Claude Console's authentication history page.

**Test 2: the rule names one identity.** Inspect the `match` block. *Pass:* `claims.oid` equals the managed identity's complete object ID. A `subject_prefix` holding the same complete ID is equivalent, and a rule built by the Console wizard contains both. *Fail:* `subject_prefix` holds a wildcard or part of a GUID, which lets in more identities than intended.

**Test 3: the rule is not shared.** *Pass:* this managed identity has a federation rule to itself, so its access can be revoked while other workloads keep theirs. *Fail:* one rule authorizes several identities.